**I was about to design my own chunk protocol for getting Claude's streamed output from my server to the web page. Is there something built in?**

There is: the Claude TypeScript SDK can relay the stream, so you need no wire format of your own. On the server, take the stream from `client.messages.stream({...})` and return it as the response body:

```typescript
return new Response(stream.toReadableStream());
```

In the browser, rebuild it from `res`, the response your server sent:

```typescript
import { MessageStream } from "@anthropic-ai/sdk/lib/MessageStream";

const stream = MessageStream.fromReadableStream(res.body!);
stream.on("text", (text) => console.log(text));
const message = await stream.finalMessage();
```

The browser gets `.on("text")` for text deltas and `finalMessage()` for the complete message, and it needs no API key. Be aware that every event is forwarded, thinking and tool calls included.